**Q: A colleague told me Rakuten got Claude Managed Agents running in several departments in about a week. That sounds fast for a company that size. Is it true?**

That matches Anthropic's July 2026 account. When Claude Managed Agents arrived, Rakuten deployed agents across four functions inside a week: product, sales, marketing, and finance. The agents were plugged into Slack, Microsoft Teams, and Rakuten's own task system. The rollout was part of what Rakuten calls AI-nization, its company-wide effort to infuse AI into everything it does for customers, business partners, and employees.